A consultancy is building an administration portal for two customers: a university with a Claude Enterprise organization and a robotics startup with a Claude Console organization. The developer planned one identical menu for both, including team groupings, spending caps, and network address restrictions.

Admin API availability differs by organization type, so the menus must differ. These endpoints are Enterprise-only:

- Groups and custom-role reads
- Claude Academy enrollments
- The Spend Limits API
- The Plugins API
- The Claude Tag API, the project tag endpoints, and the Claude Code Managed Settings API, all three in beta

The IP allowlist endpoints, also in beta, are available to both Claude Enterprise and Claude Console organizations.

The portal therefore shows groups and spend limits only for the university, which calls with an Enterprise Admin API key created in claude.ai. The IP allowlist page appears for both customers.